Anders maintains internal tooling at a manufacturer that runs its own GitHub Enterprise Server. One team's Claude plugin lives in a private repository on that server, and he wants to list it in the company's plugin catalog for claude.ai members without moving the code.

Organization sync allows this on a Team or Enterprise plan. A plugin source listed in the marketplace, the repository whose `.claude-plugin/marketplace.json` names each plugin and its location, can be private when it's on the organization's GitHub Enterprise host and the GitHub Enterprise App is installed on that repository.

Anders checks that his organization's GitHub Enterprise App is installed on the plugin's own repository, then lists it with an accepted source type: `github`, `url`, or `git-subdir`. Without the app on that repository, the source doesn't meet this condition for private sources.